Both `subagents` and its nested `inline_agents` setting start out enabled on the `multiagent_20261001` type in Claude Managed Agents (beta). Inline agents are agents that the coordinator defines itself, as opposed to those a developer lists on its roster. With the defaults untouched, a coordinator of this type can therefore delegate to self-defined agents without the developer having configured anything to permit it. Changing that behavior requires disabling a setting explicitly.